**What label should our dashboard show when `programs.efs` comes back `null` for a user profile? "Denied"?**

"Denied" would be wrong, and something like "No status" fits. On a retrieved Claude API user profile, which represents one of your end customers, `programs` has a key for each Anthropic program, and `efs` is Enterprise Frontier Safeguards. A `null` value means Anthropic has no status to report for that program. A rejection looks different: the value is an object with `status` set to `rejected`, and the other statuses are `active` and `pending`. Note that every key is `null` if Anthropic hasn't enabled programs for your organization, so all-`null` results can reflect your organization's setup rather than the customer's.